To get a reply from Claude Sonnet 5.6 with no introductory remarks, request a direct answer in the system prompt. To remind it of context, write the reminder in the user turn, and to reduce unwanted refusals, give clear instructions there too, which usually suffices. A fixed output format comes from structured outputs, once you update your schema keywords and response handling, while classification can use tools with enum fields instead. Each method takes over one job of assistant prefill, the caller-written last assistant turn that this model rejects with a 400 error.